Reading through examples of Claude handling investment work, a client relationship manager grows uneasy. She pictures a letter reaching one of her clients without anyone at the firm having read it.

That is not how the examples in Anthropic's guide "The AI Investment Firm" are meant. The guide states that in every example it outlines, "the assumption is that a person reviews and approves the work before it goes to a client, gets filed, or is acted on." The assumption covers all three outcomes: client delivery, filing and action. It holds at the top of the guide's AI maturity curve too, where Claude runs a core business process and a person reviews the exceptions and approves the results before they are acted on. If her team adapts an example, following it faithfully includes that human review and approval.